**Questions and answers about the Zscaler MCP Server plugin**

*What kind of listing is Zscaler MCP Server?*
It is a plugin. Although the name ends in "Server", the Claude marketplace files the entry among its plugins.

*Where is it listed?*
The Claude marketplace on claude.com hosts the listing. The page's address is `https://claude.com/marketplace/plugins/zscaler-mcp-server`.

*Does the listing show a verification mark?*
Yes. The marketplace marks Zscaler MCP Server with the exact words "Anthropic verified".

*What else appears with the plugin's name?*
After the verification mark, the page shows a "Plugin source" item that reads "View source".

*How can the entry be described in one sentence?*
Zscaler MCP Server is an "Anthropic verified" plugin in the Claude marketplace on claude.com.